Walking through a pull request, explaining a system, presenting a dashboard and keeping a release checklist are the four uses Anthropic named for a Claude Code feature that it put into beta on June 18, 2026. In each case Claude Code turns its session into an interactive web page that updates while the work goes on. The feature is called Artifacts, and each page it produces is an artifact.